Text extraction from a PDF takes only a few lines of Python, so those lines can appear directly in the instructions that Claude reads:

```python
import pdfplumber

with pdfplumber.open("document.pdf") as pdf:
    text = pdf.pages[0].extract_text()
```

Advanced form filling is handled elsewhere, through the link `[FORMS.md](FORMS.md)` to a bundled file. Placed under a `## Quick start` heading and a `# PDF Processing` title, the snippet and the link form a sample body for `SKILL.md`, the main instruction file of an Agent Skill on Claude Platform.